Annotating a tool class with `@JsonTypeName` sets the tool's name explicitly, and the Anthropic Java SDK uses the value as written. Without the annotation, the name is the class's simple name converted to snake case, so `GetWeather` becomes `get_weather`. This applies to classes added with `addTool(...)` on the beta `MessageCreateParams` builder. Claude's tool calls carry the tool's name, and `toolUseBlock.name()` on a `BetaToolUseBlock` returns it. The class below produces a tool named `current_weather`.

```java
@JsonTypeName("current_weather")
static class GetWeather {

    public String location;
}
```